The prototype requirement for a Model Context Protocol (MCP) Specification Enhancement Proposal (SEP) says that a working prototype must exist before the SEP can be accepted. Four forms qualify: an implementation in an official SDK as a branch or fork, a standalone proof of concept of the key mechanics, integration tests that exercise the proposed behavior, or a reference server or client. Pseudocode alone is not sufficient, and neither is a design document without code. Production quality is not required.